Where to look up a Claude Code problem depends on when it happens. A `command not found` message or a TLS failure while setting up is an installation error, and "Troubleshoot installation and login" is the page for it. When Claude Code is already running and shows an error, or its answers seem off with no error message at all, the recovery steps and checks are in the Claude Code error reference.